**Q: We build two things on Claude: a code review bot for our engineers and a summary feature that clients see. How does Anthropic's Verification Portal label each for Enterprise Frontier Safeguards?**

The test is who uses the result. When you get Enterprise Frontier Safeguards (EFS, in beta), the Verification Portal at portal.anthropic.com can ask how each organization is used. **Internal use** means only your own team uses Claude, and coding help is a typical case, so an organization that runs only the review bot fits there. **Customer use** means people outside your business use your product or service, which describes the client-facing summaries. That label holds even when the product is free, and even when end users have no way to prompt the model. If both workloads share one organization, the answer is **Customer use**.